**Choosing among four current Claude models**

Claude Fable 5.2, Claude Opus 5.6, Claude Sonnet 5.6 and Claude Haiku 5.5 all offer a 1M-token context window and a 128K-token maximum output on the synchronous Messages API. Capacity therefore does not separate them. Price, speed and purpose do.

| Model | Input / output per million tokens (MTok) | Comparative latency |
| :---- | :---- | :---- |
| Claude Fable 5.2 | $8 / $40 | Moderate |
| Claude Opus 5.6 | $4 / $20 | Moderate |
| Claude Sonnet 5.6 | $2 / $10 | Fast |
| Claude Haiku 5.5 | From $0.10 / $0.50 | Fastest |

Start from the shape of the work. Anthropic built Claude Fable 5.2 for demanding reasoning and long-horizon agentic work: agent sessions that run for hours, deep research that takes many steps, and analysis that ends in a finished document, spreadsheet or deck. It is the most expensive of the four, at twice the per-token base price of Claude Opus 5.6 and four times that of Claude Sonnet 5.6.

If response time dominates, look at the right-hand column. Claude Haiku 5.5 is rated Fastest and Claude Sonnet 5.6 Fast. Claude Fable 5.2 and Claude Opus 5.6 share the Moderate rating, so that label does not help you choose between those two. The ratings are relative to the current lineup, and the latency you observe depends on prompt length, output length and thinking effort.

Account for defaults when you compare results. The effort parameter steers how much a model thinks. On the Claude API it defaults to `high` for Claude Fable 5.2 and to `medium` for Claude Opus 5.6, Claude Sonnet 5.6 and Claude Haiku 5.5. A side-by-side trial that leaves effort unset is comparing models at different effort levels.